**`501`, `429`, and `5xx` when the OAuth `error` string is absent**

`501` from the pushed authorization request (PAR) or token endpoint of Claude Platform OAuth (beta) means Anthropic turned the endpoint off. It belongs to an ordered list for responses with no string `error`, which might not be JSON. Use the first match:

1. Any status on a refresh: follow refresh-failure handling.
2. `501`: don't retry.
3. `429` or `5xx`: retry with backoff.
4. Any other status: treat it as a fault in the request.

Such responses come from rate limiting, outages, an unknown `grant_type`, or an overlong parameter.